**The `instructions` parameter of `compact_20260112`**

`instructions` is a parameter of the Claude API's `compact_20260112` context edit, which performs compaction: replacing older conversation with a summary. Text supplied here completely replaces the default summarization prompt and is not added to it. A developer who sets it therefore becomes responsible for the full framing of the summary. This Python entry for the `edits` list states the task, what to keep and the wrapping format:

```python
{
    "type": "compact_20260112",
    "trigger": {"type": "input_tokens", "value": 150_000},
    "instructions": (
        "Summarize this research agent transcript. Note which documents "
        "have been read and which remain. Wrap the summary in <summary></summary>."
    ),
}
```